**Why four browser capabilities are opt-in on Claude Platform**

Running scripts and uploading files give a manipulated webpage more that it could steer Claude into doing. Console and network logs pose different problems: they bring additional page-controlled content to Claude, and some automation stacks cannot produce them. For these reasons `browser_toolset_20260801`, the browser use tool, ships with `javascript_exec`, `file_upload`, `read_console` and `read_network` turned off. Two conditions should both hold before you switch one on, namely that your application implements it and that the task calls for it. The switch is in `configs`, for example `"configs": {"file_upload": {"enabled": true}}`.